**Where a `${VAR}` variable may appear in a managed local MCP server**

The position of a variable decides whether a local MCP server in Claude Code's `managed-mcp.json` keeps running under restrictions in a third-party Claude Desktop deployment. Placed in the command or arguments, the variable gets the server stopped. Confined to `env` values, `${VAR}` no longer does, a change made in v3.1623.4 (2026-10-22). The restrictions in question are `allowedPluginMcpServers` and `isLocalDevMcpEnabled` with the value `false`.